Anton, a software tester, uses several connected tools with Claude. In a chat about his blood work he asks Claude to use one of them, and he is asked for consent. He suspects a bug.

The prompt is intended behavior of Claude with the HealthEx connector, which links personal health records for Claude Pro, Max, and Ultra users in the United States. In conversations where HealthEx data is being discussed, the user must consent to each integration. This protects sensitive health data from being shared inadvertently with other connectors. Anton can give consent if he wants that tool involved in the conversation.

Consent applies at the start as well: Claude connects to HealthEx only when the user explicitly chooses to enable the integration. Anthropic's Consumer Health Data Privacy Policy describes how the information is collected, used, and protected.